Users of an app built on hosted agents may want to see progress before a run ends. While Claude compresses images, inlines CSS and defers scripts for a website task, each tool call it makes can reach the app live, so people follow along as the work proceeds. Claude Managed Agents delivers these real-time updates through its event stream.